# Configuration review: turning on Unified Claude in Claude Desktop on 3P

An admin wants Unified Claude (one Claude tab for chats and tasks) on every device running Claude Desktop on third-party platforms (3P), including earlier versions. The organization uses a bootstrap server and already deletes idle chats automatically. The proposed MDM profile contains:

```json
{
  "desktopHome": "Standard",
  "chatSessionRetentionDays": 30
}
```

**Comment 1: the value is wrong.** Claude Desktop treats an unrecognized `desktopHome` value as `off`, so `Standard` with a capital S turns the Claude tab off wherever it is read. Use `standard`. Current versions read an unset key as `standard` at startup, but earlier versions need the explicit value.

**Comment 2: the key is in the wrong place.** After Claude Desktop gets a bootstrap response, it ignores `desktopHome` in the MDM profile, even if the response omits the key. Move it to the bootstrap response.

**Comment 3: retention misses tasks.** Anyone who uses `chatSessionRetentionDays` should set `taskSessionRetentionDays` too. That key covers every task, including new conversations that start as tasks. Before Claude Desktop 19.28495.0, and on a Claude apps gateway, use its earlier name, `coworkSessionRetentionDays`.

The corrected keys, with `desktopHome` delivered in the bootstrap response:

```json
{
  "desktopHome": "standard",
  "chatSessionRetentionDays": 30,
  "taskSessionRetentionDays": 30
}
```

If the organization later wants the Claude tab off, the value is `off`, set in the bootstrap response as well.